**Q: The Pinecone RAG cookbook has "Human:" and "Assistant:" inside a string. Is that simply how you call any Claude model?**

Don't assume so: the pattern was written for claude-2.1, an older model. The Claude Cookbook's Pinecone retrieval-augmented generation (RAG) tutorial, published February 18, 2024, sends a `\n\nHuman: ... \n\nAssistant:` prompt string through the Anthropic Python SDK's `client.completions.create`:

```python
client = anthropic.Anthropic(api_key=ANTHROPIC_API_KEY)

def get_completion(prompt):
    completion = client.completions.create(
        model="claude-2.1",
        prompt=prompt,
        max_tokens_to_sample=1024,
    )
    return completion.completion

answer = get_completion(create_answer_prompt(results_list, USER_QUESTION))
```

`create_answer_prompt` builds that string from the retrieved product descriptions in `results_list` and the original question in `USER_QUESTION`. The request sets `max_tokens_to_sample=1024`, and the answer text comes from `completion.completion`.